**Q: We're on Claude Enterprise and want the audit telemetry from Claude in Excel and Outlook sent to our own OpenTelemetry collector. Where do I set that up, and what will it ask for?**

An organization administrator sets it in the Claude admin console under Organization settings, Data and privacy, Monitoring, Office Agents. For Claude for M365 (the add-ins for Excel, PowerPoint, Word, and Outlook) there are three settings:

| Setting | Purpose |
| - | - |
| `otlp_endpoint` | Base URL of your OTLP collector; the add-in appends `/v1/traces` |
| `otlp_protocol` | Required: `http/json` or `http/protobuf` |
| `otlp_headers` | Optional authentication headers in `key1=value1,key2=value2` format |

Unless Anthropic has turned on Protobuf export for your organization, the add-in sends OTLP/JSON with either protocol choice.